Flight-school software for logging aircraft maintenance runs entirely in a Kubernetes cluster, with an MCP server that has no public address. Its developer wants an agent to call that server and would like an install that suits the cluster.

MCP tunnels on Claude Platform route traffic to MCP servers in a private network without hosting them. The piece that runs inside the network is the tunnel stack, and on a Kubernetes cluster it is installed with the Anthropic Helm chart. The Helm route supports both programmatic access and the manual flow for authenticating to the Tunnels API; Docker Compose is the option for a single host.

Access comes first, since the feature is a research preview: request it at `https://claude.com/form/mcp-tunnels`. A tunnel created in the Claude Console carries no traffic until the stack is running and dialed in with the tunnel token.